On a Mac, `lsof` may report less than expected about other processes when Claude Code 2.1.323 or later runs it in a sandboxed command. Tools similar to `lsof` can be affected too, and the reduced view concerns processes that the command did not start. The reason is a macOS change that version 2.1.323 made to Claude Code's Bash sandbox.